Claude Managed Agents has nowhere to put the progress updates display setting. On the Messages API, a request reveals these short notes between tool calls by setting `thinking.display` to `"updates"` and sending the `thinking-display-updates-2026-08-18` beta. An agent definition in Managed Agents contains no `thinking` field, and without that field no `display` value can be set. To track what such an agent is doing, use its session events instead.